**Same entries, different home**

Suppose you already have fallback entries written for a Claude request body and want the SDK to retry refusals instead. The entries need no reshaping, but they have to move out of the request and into the list given to the beta client-side refusal fallback middleware. Leaving a copy on the request stops the call locally with an SDK error before anything is sent. The request parameter that triggers that error is `fallbacks`, which is also the parameter whose entry format the middleware's list follows.